**I'm new to this. Can Kapture actually click things and type into forms, or does it only read pages?**

It can act on pages as well as read them. The Claude marketplace listing for Kapture Browser Automation, a plugin that controls browsers through the Model Context Protocol (MCP) and a Chrome DevTools extension, names three key features about taking action. The first is navigating and controlling browser tabs. The second is clicking, hovering over and interacting with page elements. The third is filling forms and input fields. The tool list reflects these features, with tools named `navigate`, `new_tab`, `click`, `hover`, `fill`, `select` and `keypress` among those that Kapture provides to an assistant such as Claude.